**I'm writing the IAM policy for an agent that uses the S3 example session store from the Claude Agent SDK for Python. It only saves and reads transcripts, so put and get should cover it?**

Those two aren't enough. The S3 reference adapter, `s3_session_store.py`, requires four IAM actions on the bucket/prefix:

- `s3:PutObject`
- `s3:GetObject`
- `s3:ListBucket`
- `s3:DeleteObject`

The adapter stores each transcript as a series of JSONL part files. Its `append()` writes a new part, its `load()` lists the parts before sorting and concatenating them, and its `delete()` removes all parts for a session when you invoke `delete_session_via_store()`. Grant all four actions before running your copy of the adapter in production.